**Deleting a saved server together with its secrets**

When a server saved in the MCP Inspector's catalog is no longer needed, a single CLI command clears both the entry and the secrets that the Inspector stored for it. A running Inspector web client picks up the deletion. The method is `servers/remove`, passed to `mcp-inspector --cli` through `--method`, with the entry's name in `--server`. This command removes `my-renamed-server` and its stored secrets:

```bash
mcp-inspector --cli --method servers/remove --server my-renamed-server
```